Responsibilities explain each ownership choice at Pluto, Claude Academy's example company for a Claude Enterprise rollout. Running the identity provider and knowing what the directory can express earns the IT lead, who holds the Owner role, the Structure & Identity decision. Owning change management and enablement puts Governance with the AI Center of Excellence lead, though the settings stay with the IT lead. Holding the rollout's budget line gives the CFO's delegate Spend. Answering for data risk under financial regulation makes the Payments & Trust risk lead the owner of Visibility.